**Q: In the Anthropic Python SDK's streaming code, if a `message_delta` field arrives as an empty list I can skip it, since there's nothing to add to the snapshot. Fine?**

No, skipping it is a bug. According to the CLAUDE.md contributor guide in `anthropics/anthropic-sdk-python`, a field on `message_delta` replaces the snapshot's value whenever it is present, even as `[]`. The snapshot is the value that a streaming accumulator builds up as events arrive.

Guard the assignment with `is not None`, not with truthiness. An empty list is falsy in Python, so a truthiness check would ignore it and leave the old value in place. A `signature_delta` also replaces and is not merged. The guide calls this mistake "merging a delta that replaces."